**`autoCompactWindow` and `claude_code_version`**

`autoCompactWindow` is a field that version 0.3.296 of the TypeScript Claude Agent SDK added to `AgentDefinition`. It lets a subagent auto-compact earlier than the main conversation's window. `claude_code_version`, also new in 0.3.296, is a field of the `initialize` control response. It tells a client which version of the Claude Code CLI is running, and it does so before the first turn takes place.